A developer building an inventory assistant sees a `CLAUDE_SDK_AGENT_IN_PROCESS_SERVER` warning, and the stock-lookup server that she attached to her helper agent has no effect. She had built that server with `createSdkMcpServer()` and placed the resulting object in the helper's own definition.

The placement is the cause. In the TypeScript Agent SDK, `AgentDefinition` (the configuration of a programmatically defined subagent) has an optional `mcpServers` field, an array of `AgentMcpServerSpec` entries that each specify one MCP server. A server made with `createSdkMcpServer()` belongs elsewhere: in the `mcpServers` field of `Options`. When the server object is passed in the agent's field instead, TypeScript Agent SDK v0.3.327 or later ignores it and emits that warning.

Her fix is to take the server object out of the `AgentDefinition` and put it in the `mcpServers` field of `Options`.